Killing a self-hosted Claude Managed Agents worker, as opposed to stopping it gracefully, skips teardown entirely. Teardown is the cleanup in which the worker uploads new and changed memory files and removes the memory store directories. Without it, every edit made since the last sync is lost, and the store directories under `/mnt/memory/` stay on the filesystem. Memory stores in self-hosted sandboxes are in beta.